# Picking the right cleanup call in Managed Agents (Go SDK)

Cleanup in Claude Managed Agents happens at three levels: a single attachment, a whole session, or an environment that sessions reference. The Anthropic Go SDK has four beta calls for it, and the goal decides which one fits.

**The session should go on, minus one attached file.** Detach the resource, which is the session's attachment of that file. The resource ID is the positional argument, and the session ID travels in the params.

```go
_, err = client.Beta.Sessions.Resources.Delete(ctx, resource.ID, anthropic.BetaSessionResourceDeleteParams{
    SessionID: session.ID,
})
```

**The session itself is no longer wanted.** Delete it by passing its ID and an empty params struct.

```go
_, err = client.Beta.Sessions.Delete(ctx, session.ID, anthropic.BetaSessionDeleteParams{})
```

**The environment should be frozen while its sessions keep working.** Archive it. An archived environment is read-only, and the sessions that already exist continue.

```go
_, err = client.Beta.Environments.Archive(ctx, environment.ID, anthropic.BetaEnvironmentArchiveParams{})
```

**The environment should be removed altogether.** Delete it, subject to one condition: no session may reference the environment.

```go
_, err = client.Beta.Environments.Delete(ctx, environment.ID, anthropic.BetaEnvironmentDeleteParams{})
```

For an environment, then, the deciding question is whether sessions still point at it. If some do and they must continue, archiving is the option that fits; if none do, deletion is available. The returned `err` should be checked after every one of these calls.

Three of the four calls take the target's ID and an empty params struct. `Resources.Delete` is the exception, because it needs a second ID to identify the session.